Claude reported that the volunteer schedule was finished, but Fatima, who coordinates a food bank, opens her planning folder and finds nothing new. She is about to run the whole job again.

Before repeating a Claude Cowork task, in which Claude carries out multi-step work with files, she should check two things. The first is file access. Claude can only read and write files in folders that she has connected, so she confirms that she granted Claude the appropriate file access permissions for the planning folder. The second is the destination. She rereads what Claude said when completing the task and reviews the output location it specified, which may differ from the place she was looking.

These two checks are the troubleshooting steps whenever Cowork files aren't appearing where expected.